**Why `canStartRecording()` returns an error**

`canStartRecording()` is the `IZoomVideoSDKRecordingHelper` method that checks whether a cloud recording can start in the Zoom Video SDK for Windows. According to the Zoom plugin's cloud recording guide (anthropics/knowledge-work-plugins), it returns an error for three causes: the user is not the host or has no recording permission, cloud recording is not enabled for the account, or a recording is already running. The guide's suggested fix is to check permissions and account settings.

```cpp
ZoomVideoSDKErrors err = m_recordingHelper->canStartRecording();
if (err == ZoomVideoSDKErrors_Success) {
    return true;
}
```